**Q: We renamed a model with our own alias on the gateway, and Claude Code, which connects in Bedrock format, stopped sending an effort setting. What happened?**

Claude Code doesn't recognize your alias as a model ID, and that changes the fields it sends. In the Amazon Bedrock or Google Cloud's Agent Platform format, requests for an unrecognized model ID use thinking with a fixed budget rather than adaptive reasoning, and they omit the effort and context management fields. Mid-conversation system messages are still sent. Signing in to a Claude apps gateway behaves the same way. To give the alias the capabilities of the model behind it, map that model's Anthropic ID to the alias with a `modelOverrides` entry in the settings you distribute.